# How to restore project reminders after compaction in Claude Code

Long Claude Code sessions eventually fill the context window. At that point Claude Code runs compaction, which summarizes the conversation to free space. A summary can drop details that matter, such as the package manager that the project uses. A hook, which is a user-defined shell command that Claude Code runs at a specific point in its lifecycle, can put those details back.

**1. Pick the event and matcher.** Use the `SessionStart` event with the matcher `compact`, so the command runs after every compaction.

**2. Print what Claude should remember.** Plain text that the command writes to stdout is added to Claude's context, so a simple `echo` is enough.

**3. Save the hook** in `.claude/settings.json` in the project root:

```json
{
  "hooks": {
    "SessionStart": [
      {
        "matcher": "compact",
        "hooks": [
          {
            "type": "command",
            "command": "echo 'Reminder: use Bun, not npm. Run bun test before committing. Current sprint: auth refactor.'"
          }
        ]
      }
    ]
  }
}
```

**4. Make it dynamic if needed.** Fixed text suits conventions, but any command that produces output can take the place of `echo`. Setting `command` to `git log --oneline -5` gives Claude the recent commits after each compaction.

This hook targets one moment, the point just after a summary replaces the conversation. If the aim is to give Claude the same context every time a session starts, consider putting it in CLAUDE.md instead of writing a `SessionStart` hook.